Scrolling through test results from a language port, a freelance developer sees the same error in test after test and wonders whether to patch every affected file. Anthropic's July 2026 guide to code migrations with Claude Code points elsewhere. When the same failure repeats across many tests, the fix moves upstream. The process translates code according to a rulebook, a written set of rules for turning the old language into the new one, so a repeated failure traces back to a rule. The developer amends the rule that produced the bug and regenerates only the files that rule touched. This follows what Anthropic calls the core insight of its migrations: "you don’t fix the code. You fix the process (loop) that produced the code."